Two moments in Claude API evaluation work call for a fresh look at the eval: just ahead of paying for the first complete run over the case set, and just ahead of the opening round of score-guided iteration, known as a hillclimb. Having built or verified the eval carefully at an earlier stage does not remove either checkpoint. At both, the developer goes through the eval health audit one more time.